**My switch on a Claude API user profile's `enforcement_status` lets unknown values fall through as unrestricted. Is that the right default?**

It's the wrong one. Treat any value you don't recognize as `restricted`.

`enforcement_status` summarizes the profile's open enforcement actions, which are its restrictions and bans. It is `banned` while a ban is open, `restricted` while any other action is open, and `unrestricted` when none is. In Python, the mapping looks like this:

```python
def effective_status(enforcement_status):
    if enforcement_status in ("banned", "unrestricted"):
        return enforcement_status
    return "restricted"
```

Responses omit the field when the request's `anthropic-beta` header has `user-profiles-2026-09-04` or an earlier user profiles beta. Remove that beta to get it.